Priya runs the platform team at a logistics firm, where requests pass through an LLM gateway that exposes a model under the name `my-gateway-opus`. Developers ask at what size Claude Code will compact their conversations, since none of them set an auto-compact window (the fill level at which Claude Code compacts). For a model ID that Claude Code doesn't recognize, such as a gateway alias, the default is the context window Claude Code assumes for that ID. A warning names the assumed size, for example `context assumed to be 1m tokens`. If that matches the model's real window, Priya has nothing to correct. Otherwise, when the alias stands for a model Claude Code knows, she can add a `modelOverrides` entry that maps the Anthropic model ID to her ID, such as `"claude-opus-4-8": "my-gateway-opus"`.